**Model requests that your agent's task doesn't explain**

Some model requests in a session may exist to evaluate a tool call, not to advance the task. With the Claude Managed Agents beta on Amazon Bedrock, the service can send these additional requests when a toolset uses the `auto` permission policy, under which a call can run, wait for approval or be denied. To learn how they are billed, open AWS's guide to Claude Managed Agents and read its Charges section.